Lucia's bookkeeping startup gave Claude a handful of tools through the Claude API and let it decide how to reconcile each client's monthly receipts. Most runs finish, some don't, and similar jobs take different routes. She wonders whether her team broke something.

What they built is an agent: Claude receives basic tools and formulates its own plan for using them. Two known downsides of agents match her symptoms. Their successful task completion rate is lower than that of workflows, and their behavior is less predictable. A workflow, by comparison, is a predefined series of calls to Claude with more predictable and reliable execution.

Monthly reconciliation follows steps Lucia can list ahead of time, so she does not need an agent's flexibility. Her team can rewrite the job as a workflow, with one call per subtask, such as extracting amounts and then categorizing each receipt.